**Q: Two clients, A and B. To keep A's problems away from B under EFS, do I spin up a Google Cloud project for each?**

You don't need to. With Enterprise Frontier Safeguards (EFS, in beta) on Claude models on Google Cloud (Google managed), the separation happens through user profiles. Client A and client B each get their own user profile in your Anthropic organization.

Requests for both clients travel through your Google Cloud project that has EFS turned on and stores retained data in your bucket. On every request made for A you send A's profile ID, and on every request made for B you send B's. Because each request identifies its end customer, an issue with A can be isolated from B and from your other customers.